**Choosing a log destination for an MCP server**

Sending log messages through the Model Context Protocol itself is a deprecated approach: as of protocol version `2026-07-28`, that status applies to `notifications/message`. A server author who needs a logging method that works across all transports can use OpenTelemetry. When the MCP server runs over stdio, structured output to stderr is the other option. These two routes, stderr and OpenTelemetry, make up MCP server logging.